Update Agent is the Claude Managed Agents endpoint that changes an existing agent. It is called as `POST /v1/agents/{agent_id}`, and its one path parameter, `agent_id`, is a string that holds the unique identifier of the agent to update. The endpoint belongs to the beta part of the Claude API, and requests carry the header `anthropic-beta: managed-agents-2026-04-01`. A successful call returns the agent as a `BetaManagedAgentsAgent` object.